# Walkthrough: a command-line helper that summarizes one plugin

This Python helper formats the JSON returned by `GET /v1/organizations/plugins/{plugin_id}` in the Plugins API (Claude Enterprise organizations only; Enterprise Admin API key with `read:plugins`).

```python
LABELS = {"mcp_server": "manifest key", "hook": "event", "cli": "executable"}

def summarize(status_code, plugin):
    if status_code == 400:
        return "Check that the ID starts with plugin_"
    if status_code == 404:
        return "Not in this organization's inventory"
    lines = [f"updated_at: {plugin['updated_at']}"]
    if plugin["components"] is None:
        return lines[0] + "\ncomponents not recorded"
    for c in plugin["components"]:
        label = LABELS.get(c["type"], "name")
        lines.append(f"{c['type']} {label}={c['name']} {c['description'] or ''}")
    return "\n".join(lines)
```

**The two error branches.** They stay separate because they need different fixes. An ID without the `plugin_` prefix produces `400`; a properly prefixed ID that the organization's inventory does not contain produces `404`.

**The labels.** Every component has `type`, `name`, and `description`, yet `name` holds different things: an MCP server's key in the manifest, the event that a hook runs on, or a CLI's executable name. For these three types, `description` is invariably `null`, hence the `or ''`.

**No sorting.** Components already come grouped as `skill`, `mcp_server`, `command`, `agent`, `hook`, `cli`, and by name within each type. A `null` field means that nothing was recorded, so the helper reports it explicitly.

**Reading the timestamp.** The first output line should not be read as "last modified in any way." It advances when the served version changes, when the plugin gets pinned (`served_version_pinned` flips to `true` and stays there), and normally when a version is stored. A waiting version advances it upon being served, not necessarily upon storage. Edits to installation settings or shares, and scan-only changes, do not touch it.